tiktok-ads-catalog-commerce belongs to TikTok Ads Optimizer - Automations.app, a plugin in the Claude marketplace with 11 read-only agent skills. The skill audits two kinds of TikTok advertising: web/app Catalog Ads, and TikTok Shop campaigns that are eligible. Its description adds that it does so "without conflating workflows," meaning the two are not treated as the same process.